Creating a blocked list in Zoom Phone requires the granular OAuth scope `phone:write:blocked_list`, changing it requires `phone:update:blocked_list`, and removing it requires `phone:delete:blocked_list`. Reading is split in two: `phone:read:blocked_list` returns access to blocked list details, while listing blocked lists uses `phone:read:list_blocked_lists`. No unsuffixed form is listed, so each name ends in `:admin` or `:master`, as in `phone:delete:blocked_list:master`. These five mappings make up the Blocked List table in `granular-scopes.md`, part of the partner-built Zoom plugin for Claude.